Some Claude Code cloud sessions run on an image that lacks the GitHub CLI, and version 2.1.288 supplied a built-in command for that case. Since version 2.1.290, pointing it away from github.com through `GH_HOST` or `GH_REPO` results in a refusal. A caller who needs a different host passes `--hostname` or gives a full URL, and stderr carries a note about the request. The command is the built-in `gh api`.